**No approval card, no read: unverified artifact files in Cowork**

Setting a local Cowork session in the Claude Desktop app to skip all approvals is one way to have a session that can't display an approval card. In such a session, Claude Code declines to read any artifact file it can't confirm as a regular file in the connected folders. The Artifact tool result normally says `Reading a local file from outside this session's connected folders, or through a link, needs the approval card, and no one can answer it in this Cowork session.` A file that couldn't even be examined produces text naming the failure, for example `cannot read file_path (ENOENT)`.